# Four mistaken assumptions about thinking blocks on Claude Haiku 5.5

Claude API clients replay earlier `thinking` blocks with the conversation. The *prefix check* verifies that nothing before a block has changed, and `prefix_mismatch_behavior` (`"error"` or `"drop_block"`) chooses the response to a failure.

**"Haiku models tolerate rewritten history."** Claude Haiku 4.5 never runs the prefix check, but Claude Haiku 5.5 does. On 2026-10-14 an edited history sent to Claude Haiku 5.5 was rejected with 400 in `"error"` mode, lost its blocks as `prefix_binding_mismatch` in `"drop_block"` mode, and was recorded as `thinking_mismatch_allowed` when the field was absent.

**"Turning thinking off turns the check off."** Blocks that already sit in the history are still checked. An edited conversation sent with `thinking: {"type": "disabled"}` and nothing but the beta header came back listing `thinking_mismatch_allowed`.

**"With thinking off, `drop_block` can clean up after an edit."** Claude Haiku 5.5 allows `{"type": "disabled"}` at effort `high` or below, yet `block_binding` works only alongside `thinking: {"type": "adaptive"}`. Sending `block_binding` with disabled thinking returns 400, which leaves no `drop_block` in that mode. Two remedies remain: only ever append to the history, or remove the thinking blocks starting at the edited turn.

**"Any Claude model's reasoning can be handed down to it."** Claude Haiku 5.5 reads thinking from Claude Sonnet 5, Claude Opus 4.8, Claude Haiku 4.5 and earlier models. It cannot read Claude Sonnet 5.5, Claude Opus 5, Claude Opus 5.5, or any Claude Fable or Claude Mythos model. Those blocks are left out of the request, which returns 200 in either mode. With the beta header on, each one is reported in this form:

```
{"type": "thinking_dropped", "reason": "model_binding_mismatch", "path": ...}
```